A staffing agency's job-description writer began as a tool for its recruiters. Next month client companies will log in and use it directly, and the developer has penciled in the relabeling as a five-minute task on launch day.

In the Verification Portal, this is a switch from **Internal use** (only the company's team uses Claude) to **Customer use** (people outside the business use the product). Anthropic support handles some of these switches. Examples include organizations whose company accepted the terms for Enterprise Frontier Safeguards (EFS, in beta on Claude Platform), and organizations with Cyber Verification Program access or any form of zero data retention.

The agency accepted the EFS terms, so it contacts support ahead of launch. EFS is also for internal use only unless Anthropic approves the company to offer it to customers.